**Q: Does computer use count as ZDR eligible, and where do all those screenshots end up?**

Claude's computer use tool is eligible for zero data retention (ZDR), with an exception to check: restrictions apply to the models designated as Covered Models, so find out whether the model you plan to use is one of them. As for storage, computer use is a client-side tool. Your application executes the actions that Claude requests, which means the screenshots and files are captured in your environment and stored there, not by Anthropic. When Claude calls the `screenshot` member tool of `computer_toolset_20260801`, for example, it's your code that grabs the image on the machine you control and returns it as the tool result.